When Anthropic has verified a developer's identity, that developer's plugins appear in the Claude marketplace under the Verified developer tier. Among the plugins carrying this tier is one made by Serdar Oztetik, which lets an agent call or text the user's iPhone or Android phone. Its name is CallMeMCP Phone.